Slow, lengthy responses shrink the time left to reuse a cached Claude prompt prefix. After 4 minutes of streaming, a 5-minute entry has roughly 1 minute remaining, and the next request that depends on the prefix has to begin within it. The reason is that the clock starts with the request that wrote or read the entry, not when its response finishes. That rule defines how the cache lifetime is measured in Claude API prompt caching.